**The `<frontend_aesthetics>` system prompt snippet**

`<frontend_aesthetics>` is the tag that wraps Anthropic's sample system prompt snippet for better frontend design from Claude models such as Claude Opus 4.5 and Claude Opus 4.6. It opens by naming the problem and the goal:

```text
You tend to converge toward generic, "on distribution" outputs. In frontend design, this
creates what users call the "AI slop" aesthetic. Avoid this: make creative, distinctive
frontends that surprise and delight.
```

After this opening, the snippet gives direction in four areas: typography, color and theme, motion, and backgrounds.